**From ~95% to ~65%: a sequence of events in skill maintenance at Anthropic**

Anthropic's data team runs an analytics agent built on Claude and guided by skills, which are folders of markdown the agent reads on demand. The team described the following in "How Anthropic enables self-service data analytics with Claude" (June 3, 2026).

**At launch.** The agent's offline accuracy stood at ~95%.

**Over the next month.** Offline accuracy drifted down to ~65%. The team's explanation is that skill docs describe a data model that changes daily, so unmaintained docs are wrong within weeks.

**The response.** The team began treating maintenance as an engineering problem. It placed the skill markdown files in the same repo as its transformation models, so the PR that alters a model also updates the doc describing it. A code-review hook flags any reporting-model change that leaves skill files untouched.

**At publication.** Roughly 90% of the team's data-model PRs carried a skill change in the same diff. The team also regularly pruned skill scaffolding as models improved and earlier failure modes ceased to apply.

**On every merge.** The data repo is the one canonical source. A merged skill syncs automatically to a plugin marketplace for IDE users and to cloud-storage blobs for hosted apps that read a single file, and it is served directly as resources over MCP. The team's rule is that one skill must answer identically in Slack, the IDE, a dashboard tool and standalone agent sessions, and it avoids hardcoded repo paths and surface-specific namespaces for portability.

**On every eval run.** Results go into a warehouse table like telemetry, recording skill version, git SHA, model ID, per-assertion pass/fail, token count and wall-clock time. The resulting time series catches slow regressions that one CI run would miss.